A screenwriting feedback tool runs on Claude Fable 5.2. Its Java developer wants the server to fall back to another model when a script is refused, and has been hunting for the setting on the builder used with `client.messages()`.

The server-side `fallbacks` parameter of the Claude API belongs on the beta messages call, accompanied by the beta header `server-side-fallback-2026-07-01`. The Claude Java SDK defines `MessageCreateParams` in two packages, and this feature needs the beta one:

```java
import com.anthropic.models.beta.AnthropicBeta;
import com.anthropic.models.beta.messages.MessageCreateParams;

MessageCreateParams params = MessageCreateParams.builder()
    .model("claude-fable-5-2")
    .maxTokens(16000L)
    .fallbacksDefault()
    .addBeta(AnthropicBeta.SERVER_SIDE_FALLBACK_2026_07_01)
    .addUserMessage(sceneText)
    .build();
```

`.fallbacksDefault()` opts in to refusal fallbacks, and `.addBeta(...)` supplies the header. The params are then sent through `client.beta().messages()`. Without opting in, a refused request simply stops.